**Q: We start Claude Code on SSH hosts through our own launcher. If it's missing on a server, Claude Desktop on 3P refuses the session, correct?**

Earlier versions do, except with an Amazon Bedrock named profile. In Claude Desktop on third-party (3P) 20.12914.0 or later, where the credential kind needs an AWS or Google sign-in on a Linux or macOS host, a new SSH remote session uses the user's sign-in there if no launcher is found.

Before updating, check that every host in `sshHostAllowlist`, the list of permitted hosts, names your launcher, or remove the host. Confirm too that `claudeCodeProcessWrapperEnabled` is `true` on every device, and in your bootstrap response if you use a bootstrap server. A device without that setting skips the launcher.